**Tools tab (MCP Inspector web client)**

The Tools tab of the MCP Inspector web client, the graphical tool for testing Model Context Protocol servers, appears when the connected server has the `tools` capability. Selecting a tool displays its description, its annotations and a form generated from its input schema. Fill in the form, press **Execute Tool**, and the result appears underneath, with native rendering for structured content, embedded resources and images. When the server belongs to the modern protocol era rather than the legacy one, the screen adds mirrored `Mcp-Param-*` headers, excluded tools and distinct `-32602` error panels.